# How to set effort, ultracode, and fast mode in Claude Code

The effort level in Claude Code controls how much reasoning the model applies. These steps change it, along with two related switches, from inside a session. Type each command at the start of a message, because commands are recognized only there.

1. **See the current level.** Run `/effort status` to print it.

2. **Pick a level.** `/effort` accepts `low` through `xhigh`, `max`, or `auto`:

   ```
   /effort xhigh
   /effort auto
   ```

   The `max` level is session-only, so set it again in each session where you want it. In non-interactive mode (`-p`), `/effort` works on v2.1.205 or later.

3. **Switch ultracode for the session.** The same command controls ultracode:

   ```
   /effort ultracode on
   /effort ultracode off
   ```

   `/effort ultracode` with no further argument also turns it on for the session. The explicit `on` and `off` arguments require Claude Code v2.1.284 or later. For a choice that persists, use the `ultracode` settings key.

4. **Toggle fast mode.** Fast mode has its own command: `/fast`, `/fast on`, or `/fast off`. You can run it even while Claude is working. Its availability in non-interactive mode with `-p` is limited, so don't assume that a script can toggle it the way an interactive session can.

5. **Check usage.** Run `/usage`. Typing `/cost` does the same thing, because `/cost` is an alias for `/usage`. Claude Code runs `/usage` immediately, without interrupting a response in progress.